Personal Finance is a Claude feature that isn't available on Team and Enterprise plans. For that reason it doesn't move when a personal Claude account (Free, Pro, Max, or Ultra) migrates into an organization's workspace. Anyone who has used it should unlink their banks before starting the move, while the personal account is still open.